# Design note: an internal dashboard of federation issuers

**Goal.** The platform team wants one screen that shows the organization's federation issuers, the recorded changes to each, and the polling values that the API reports.

**Data feed.** The dashboard reads from List Federation Issuers in the Claude API, `GET /v1/organizations/federation_issuers`. The operation lists the issuers in the caller's organization and is documented among the beta organization endpoints. The backend authenticates with an OAuth access token that has the `org:admin` scope, since Admin API keys are not accepted there.

**Two views.** The "Current" tab sends no filter. `include_archived` is false by default, so archived issuers stay out of that view without extra work. The "History" tab passes `include_archived=true`, because archived issuers are returned only when that value is set.

**History columns.** The example response shows six audit fields on an issuer, which map to three column pairs:

| Event | Timestamp | Actor |
|---|---|---|
| Creation | `created_at` | `created_by_actor_id` |
| Update | `updated_at` | `updated_by_actor_id` |
| Archival | `archived_at` | `archived_by_actor_id` |

**Polling columns.** Three values come from the nested `poll_status` object: `consecutive_failures`, `last_fetched_at` and `next_poll_at`. The dashboard sorts rows by `consecutive_failures` so that the highest counts appear first.

**Detail drawer.** Opening a row shows the issuer's `jwks` object. In the example response its `type` is `"discovery"`, and it contains `ca_cert_pem` and `discovery_base`. The drawer reads `jwks.type` before it renders those two fields, because the layout is based on that single example.